While adding a remote MCP (Model Context Protocol) server to Claude, a support-team supervisor picks **No sign-in**, and the place to add a header vanishes. His **Add custom connector** dialog lists Sign-in or Authentication choices rather than a Sign-in method menu.

In this form of the dialog, where headers go depends on the choice. With **API key** chosen, he enters the key, chooses the header Claude sends it in, and adds any others under **Additional headers**. With another option chosen, headers go under **Request headers**. If neither label is visible, he opens **Advanced**.

The disappearance has a specific cause: when **API key** is one of the choices, choosing **No sign-in** hides the headers. Since his server needs a key, **API key** is the option to select. Claude sends the stored headers on every request to the server.